During review, a teammate approves a courier company's status checker because its HTTP call has `timeout=(5, 60)`. He reads that as a promise that each check on the route-planning agent ends within about a minute. A second service uses `httpx.Timeout(120)` on the same assumption.

Neither setting limits total call duration. Both are per-chunk read timeouts: the clock resets on every byte received, so a response that trickles in can block forever. For that reason, polling Claude Managed Agents session events in Python is better done through the Anthropic SDK than through raw `requests` or `httpx`:

```python
events = client.beta.sessions.events.list(
    session_id=session.id,
)
for event in events.data:
    print(f"{event.type}: {event.id}")
```

If the team keeps its hand-rolled loop, a hard wall-clock deadline has to come from elsewhere, either by tracking `time.monotonic()` at the loop level and bailing out explicitly or by wrapping the call with `asyncio.wait_for()`.